# How to create a Verification Portal link for an end customer (Claude API, beta)

This procedure uses the Create Action URL endpoint of the Claude API's beta user profiles API. Its result is a link that takes a user profile's end customer to the Verification Portal.

**Step 1: Pick the profile.** The `user_profile_id` path parameter is a string identifying the user profile that the action is for. These IDs look like `uprof_...`. Store the ID in `USER_PROFILE_ID`, and keep your key in `ANTHROPIC_API_KEY`.

**Step 2: Send the request.**

```bash
curl https://api.anthropic.com/v1/user_profiles/$USER_PROFILE_ID/action_urls \
    -H 'Content-Type: application/json' \
    -H 'anthropic-version: 2026-10-21' \
    -H "Authorization: Bearer $ANTHROPIC_API_KEY" \
    -d '{
          "action": {
            "type": "enroll_end_user"
          }
        }'
```

The profile ID appears only in the URL path here. The body holds nothing but the action.

**Step 3: Read the response.** A 200 response has this shape:

```json
{
  "expires_at": "2026-03-15T10:15:00Z",
  "type": "user_profile_action_url",
  "url": "https://platform.claude.com/user-profiles/enrollment/M3J0bGJxZ2ppMnptbnB1"
}
```

Three fields appear in it. `url` is the link itself, which in this sample points to an enrollment path on `platform.claude.com`. `expires_at` is a timestamp, here `2026-03-15T10:15:00Z`. `type` labels the object as `"user_profile_action_url"`.

**Step 4: Hand over the link.** Give the value of `url` to the end customer whom the `uprof_...` profile represents. That person opens it and arrives at the Verification Portal.